**Design note: the life of a reply bubble in a Managed Agents chat interface**

Our chat view reads a Claude Managed Agents session stream through the Python SDK. Without further options, agent text would show up only as buffered `agent.message` events, each emitted after its model request completes. We want text on screen during generation, so the connection opts in to live previews through the beta sessions client:

```python
stream = client.beta.sessions.events.stream(
    session_id=session.id,
    event_deltas=["agent.message"],
)
```

A bubble opens on `event_start`, which names the `type` and `id` of the coming event, and grows with each `event_delta`:

```json
{"type": "event_start", "event": {"type": "agent.message", "id": "sevt_01abc..."}}
{"type": "event_delta", "event_id": "sevt_01abc...", "delta": {"type": "content_delta", "index": 0, "content": {"type": "text", "text": "Here is the summary"}}}
```

The bubble has two ways to close. On a normal turn the sequence does not vary: `session.status_running`, then `span.model_request_start`, `event_start`, the `event_delta` events, the buffered `agent.message`, and finally `span.model_request_end`. The buffered message replaces the previewed text before the span ends.

On a turn that errors or is interrupted, the buffered message might not be delivered at all. The stream still emits `span.model_request_end`, so the view treats that event as the signal to close any bubble still waiting for its message.

For assembling and replacing text, we use the accumulator helper that ships with the Python SDK. The TypeScript and Go SDKs include such a helper too. A port to any other SDK would implement the same steps by hand on the generated event types.